**Q: If I give Anthropic a client ID and secret for my Claude connector, what do they do with it? Do my users get connected without approving anything?**

Users still approve the connection. With `oauth_anthropic_creds`, known as Anthropic-held client credentials, you create an OAuth client for Claude in your own authorization server and then enter its client ID and secret in the developer portal.

Anthropic uses those credentials for one purpose: token exchange on behalf of users who have consented. Each person who connects your remote MCP server goes through your standard OAuth consent screen. The credentials are tied to exact server URLs, so this type isn't available for a listing with a URL pattern, where each customer enters their own URL.